A developer at a property-management startup is adding a feature that reads uploaded lease PDFs. She remembers that uploading documents to Claude once involved a beta opt-in, so she has started hunting for the header string to attach to her Ruby requests before writing any code.

She can stop looking. The Claude Files API, which lets an application upload a file and then refer to it by ID in messages, is out of beta. In the Anthropic Ruby SDK it lives at `client.files`, and no beta header is sent. The requirement is SDK version 1.64.0 or later.

```ruby
require "pathname"

file = client.files.upload(
  file: Anthropic::FilePart.new(Pathname("lease.pdf"), content_type: "application/pdf")
)
```

The returned `file.id` then goes into an ordinary `client.messages.create` request.